`provider = anthropic.admin` routes a resource to the aliased block that holds organization-level access in a configuration for Anthropic's Terraform provider on the Claude API. When the configuration also manages workspace resources, every organization resource and data source needs that line. The aliased block names the organization-level profile in `profile`, here the one from `ant auth login --profile admin --scope org:admin`, and it can't set `workspace_id`.

```hcl
provider "anthropic" {
  alias           = "admin"
  organization_id = var.organization_id
  profile         = "admin"
}

resource "anthropic_workspace" "research" {
  provider = anthropic.admin
  name     = "research"
}
```